The Data retention page in the Claude Console (platform.claude.com/data-controls/retention) is where Admin API users fetch the setup file for customer-owned storage on Amazon S3 in Enterprise Frontier Safeguards (beta). An Organization Admin opens the page, selects **Organization** at the top, clicks **Finish setup** beside the registered bucket, and stops at **Create in AWS**. The Claude Console fills your values into the file and its commands. You can create the same AWS resources another way, as long as they match that file.